"Where do I put the prompt?" asks a developer prototyping a homework-feedback tool for chemistry teachers. She wants to open a conversation on Claude Managed Agents straight away, and she has nothing yet for that conversation to point to.

Every Managed Agents flow begins with the agent object, a persisted, versioned configuration holding the model, system prompt and tools. A session, which is a stateful interaction with an agent, cannot exist without one. Her first call is therefore `POST /v1/agents`:

```json
{
  "name": "Chemistry feedback",
  "model": "claude-opus-5-6",
  "system": "Give feedback on lab reports."
}
```

She creates this agent once and keeps its ID. Each time she starts a session, she references that ID along with an environment, the template for the container where tools run. In the Python SDK's beta namespace:

```python
session = client.beta.sessions.create(
    agent=AGENT_ID,
    environment_id=ENVIRONMENT_ID,
)
```